An accountant named Piet already has a website, with service descriptions he spent weeks writing and portraits of his staff. He would like to move it to a new home, but he has read that design-copying tools leave a site's text and images behind, and he does not want to lose his.

WeInc's Copy Any Design plugin for Claude treats this case differently from copying someone else's site. Normally, WeInc says, the other site's words and photos are never taken. When a user asks Claude, "Rebuild my website on WeInc", the user's own words and pictures are kept, on one condition: WeInc first confirms that the site belongs to that user. For Piet, this means sharing the link to his existing site and making that request. His descriptions and portraits carry over once WeInc has confirmed that the site is his.